"> Render" is a toggle that `build-report.mjs`, the claude-api skill's full eval viewer, adds without configuration to fenced `html`, `svg` and `json` blocks inside an assistant turn's `content`. The viewer suppresses it on any turn that already has attachments. An output of a Claude app should therefore go into `Turn.attachments`, the turn's structured slot, exactly once. The runner should neither save an extra screenshot of that output as a separate file nor depend on a fenced block in the response text to show it.